**My error handler for Claude Tag credentials expects `credential_limit_exceeded` whenever I go over a limit, but an oversized request came back as a 400 without any code. Is that a bug?**

That's the expected behavior. The Claude Tag API (beta, Claude Enterprise organizations only) uses `credential_limit_exceeded` for one situation: adding a credential to a Bundle that already holds 100. Field limits work differently. A request outside one of them, such as a `display_name` over 255 characters or more than 100 `allowed_hosts` entries, returns `400` with no error code.

Write the handler so that it copes with a missing code. When a credential request returns a code-less `400`, compare the sizes and counts of its fields with their limits.